The `SameSite` attribute matters for one cookie in Sign in with Claude (Claude Platform, beta): the one connecting a browser to the `state`, `nonce` and PKCE code verifier stored for its sign-in. Set it to `Lax`, since the cookie must arrive on the redirect coming from `auth.claude.com`. Nothing forces that cookie to be your main session cookie. Issue a separate one for the sign-in, and the main session cookie can keep `Strict`.